The home directory is the place to look for the finished report, which remains on the user's own machine and is not published anywhere. These statements about where the output goes are made by the marketplace listing for Receipts, the Claude Code plugin that writes a personal impact report for a self-review or for justifying usage to a manager.